**Q: Someone told me a lawyer at Anthropic has an AI payphone on his desk. He must be a programmer on the side, right?**

The payphone is real, but Mark Pike, the Anthropic product lawyer who built it, doesn't know how to code. As Anthropic described it in December 2025, it is a vintage payphone that rings when a "legal challenge coin" is tapped against it. An AI bot answers, figures out what the caller needs and routes them to the right attorney. Pike rejects the idea that he is learning to program: "I partner with Claude to tackle certain projects that involve coding, but I am not the one coding. I'm just very good at troubleshooting."